An error during a Docker Compose backup load in self-hosted Claude Managed Agents has a simple remedy: correct what caused it, then rerun the same load command. That command begins with `DROP DATABASE IF EXISTS` on the `_restored` database, which is the second database that receives the backup. You'll know that the load worked when no error follows the printed `DROP DATABASE` and `CREATE DATABASE`.